**Q: I'm stepping a Ruby tool runner with `next_message`. It hands me Claude's message, fine, but have the tools run yet? Where did their output go?**

They have. By the time `runner.next_message` returns, the Claude Ruby SDK's tool runner (beta) has executed that turn's tools and appended their results to the history as a user-role message. Ruby provides no hook that returns those results, so you read them from the history, where they are the final entry of `runner.params[:messages]`.

```ruby
message = runner.next_message
tool_results = runner.params[:messages].last
```

The timing works in your favor. At this point the results exist but Claude hasn't received them, because they travel with the next request. That gap is where you check them, for instance to find blocks whose `:is_error` is set.